**Should I forbid Claude from creating any file that isn't part of the deliverable? Temp files look like a bug to me.**

They're usually working material. Anthropic's prompting guidance for current models, including Claude 4.6 and later models and Claude Haiku 4.5, notes that Claude's latest models might sometimes create new files for testing and iteration, particularly when working with code. Python scripts are the typical case. Claude treats them as a temporary scratchpad before saving its final output.

A ban could cost you quality, because temporary files can improve outcomes, particularly in agentic coding. If the leftover clutter is what bothers you, let Claude use its scratch files and instruct it to remove them at the end of the task.